**Diagnosing `AWS default-chain credential resolve timed out`**

To diagnose `AWS default-chain credential resolve timed out` in Claude Code, run the identity check in the same shell with the same `AWS_PROFILE`:

```bash
aws sts get-caller-identity
```

If this command also hangs, fix the profile; a `credential_process` command that prompts interactively is a common cause. Also complete any sign-in step before you start Claude Code, for example:

```bash
aws sso login --profile myprofile
```